`data-operations` is a component of the ActiveCampaign plugin for Claude that performs bulk contact operations: mass tagging, list migration, field cleanup and data import. The plugin's listing in the Claude marketplace states that it "Always previews changes and warns about automation triggers before executing."